Marisol runs a small sales team at a logistics software company. Most of her working day happens in Claude, where she drafts proposals and plans her week, but whenever she needs to know what a client said on a recent call, she has to switch to another system and dig around. She wants to look up those conversations, make sense of them, and follow up from the same place.

Attention is a connector listed in the Claude marketplace for this purpose. Its tagline is "Search, analyze, and act on client conversations," and it lets users search, analyze and take action on their sales conversations directly from Claude. Marisol can add it from the Attention page in the Claude marketplace using the Add to Claude button, which opens in a new tab.